The filled-in text of a Model Context Protocol (MCP) prompt template reaches the client as a list of messages, each pairing a `role` with a `content` object. In the code review example for specification version 2026-07-28, the single message is:

```json
{"role": "user", "content": {"type": "text", "text": "Please review this Python code:\ndef hello():\n    print('world')"}}
```

That list is the `messages` array, which appears with a `description` and `"resultType": "complete"` in the example result of a `prompts/get` request.